Beyond the Visual Studio linker settings, two more conditions appear in the Zoom plugin's linker-error checklist for the Zoom Meeting SDK for Windows. First, the project and the SDK should share one architecture, x64. Second, the SDK's DLL should sit either beside the executable or in PATH. The plugin, published in Anthropic's knowledge-work-plugins repository, meets the second condition by copying the file `SDK\x64\bin\sdk.dll` into the output directory.